To hear back from people who run a Claude Code slash command obtained from a marketplace, an author can close the command's output with a short rating prompt. Four choices are offered: 👍 for helpful, 👎 for not helpful, 🐛 for a bug found and 💡 for a suggestion. Replies come as a single emoji or through a feedback subcommand, written with a placeholder name as `/command feedback`. This suggestion comes from the marketplace-considerations reference in the plugin-dev plugin's command-development skill, published in Anthropic's claude-plugins-official repository on GitHub.